`webinar:read:local_recording_token` is the granular OAuth scope for the Zoom endpoint "Get a webinar's join token for local recording", according to the scopes reference in the Zoom plugin, a partner-built Claude plugin in Anthropic's knowledge-work-plugins repository. The endpoint is also listed with `webinar:read:local_recording_token:admin`. Unlike most webinar endpoints in that reference, it has no variant ending in `:master`.